An enablement manager, Solveig, is preparing a slide that shows new reps what their weekly account-change report will look like. The watchlist skill in the partner-built Common Room plugin (anthropics/knowledge-work-plugins) defines that layout in a template, which begins as follows:

```
## Watchlist — [window]

### Act on these
| # | Account / Contact | What changed | When | Why it matters | Next step |
|---|---|---|---|---|---|

### Champion moves
| Contact | From | To | New title | Role started | Fit | Next step |
|---|---|---|---|---|---|---|

### Also changed
[One line per account with a smaller change]
```

The heading states the window, which is the last 7 days unless the seller gives a start date. "Act on these" holds the three to five changes most worth acting on. "Champion moves" lists champions who changed companies, with the month the role started and a fit rating of Strong, Possible or Poor. "Also changed" gives one line to each account with a smaller change.